**Q: Which settings come back on a Claude Tag channel or workspace, and what's the parallel `sources` block for?**

In the Claude Tag API (beta, Claude Enterprise organizations only), both Slack channel and Slack workspace objects have a `settings` object with six fields: `enabled`, `instructions`, `model`, `environment_id`, `guest_policy`, and `reply_mode`.

The `sources` object repeats those six names and identifies the level that each stored value comes from. For a channel that stores only instructions, it looks like this:

```json
"sources": {
  "enabled": null,
  "instructions": [
    {
      "type": "slack_channel",
      "slack_channel_id": "slch_011CZkZmRt4vNq8sHbYw2KdX"
    }
  ],
  "model": null,
  "environment_id": null,
  "guest_policy": null,
  "reply_mode": null
}
```

A workspace that stores instructions shows an entry of type `slack_workspace` with a `slack_workspace_id` there.